Marisol runs a twelve-person company that resurfaces playgrounds. Her customers so far have been private schools, and she wants to start selling to cities and counties in the United States. She already works in Claude and wonders whether something there covers that market.

The Claude marketplace has a listing for this purpose, Civic IQ, at claude.com/marketplace/plugins/civic-iq. It describes itself as "Sales intelligence for selling to US state and local government: open RFPs, pre-RFP meeting signals, agency contacts and vendor spend." An RFP is a request for proposals. Pre-RFP meeting signals are projects that agencies discuss in public council and board meetings. Vendor spend shows which vendors agencies pay, and for what.

To begin, Marisol would open the listing and choose "Add to Claude". She needs a Civic IQ account. A free plan exists with no credit card, though vendor spend belongs to the paid plans.